**My log parser looks for "Needed one of:" in Compliance API permission failures, but it missed one from a delete call. Bug on my side?**

The parser is too narrow. Anthropic's Compliance API answers any call that exceeds the key's scopes with HTTP 403 and an `error.type` of `permission_error`, but the message wording varies. Most endpoints use this format:

```
Missing required scopes. Got: [<scopes the key carries>] Needed one of: [<scopes the endpoint accepts>]
```

The delete endpoints write `Needed: [...]` in place of `Needed one of: [...]`. Match both forms. In either case, the list after `Got:` holds the scopes on the key you sent, so comparing it with the second list tells you which scope is missing.